# Reference Sheet: The Tools of the Parallel Search Plugin

Parallel Search can be added to Claude from the Claude marketplace, where its page is claude.com/marketplace/plugins/parallel-search. It covers web search, web research and scraping of public web pages. Its listing names 12 tools, grouped below by their names.

| Group by name | Tools |
|---|---|
| General web | `web_search`, `web_fetch`, `web_research`, `web_decisions` |
| Verticals | `find_verticals`, `search_vertical` |
| Images | `image_search` |
| Feedback | `send_feedback` |
| Monitoring | `web_monitor_create`, `web_monitor_list`, `web_monitor_events`, `web_monitor_cancel` |

**Availability.** The table shows the full published list. According to the listing, the tools a person can use vary by account and client.

**Monitoring.** Four of the twelve tools share the `web_monitor_` prefix, ending in `create`, `list`, `events` and `cancel`. They belong to web monitoring, which the listing describes as a way to track changes over time. Two conditions come with this feature. A user has to sign in to Parallel before using monitoring, and every scheduled monitor run is billed.

**Specialized sources.** In addition to monitoring, the listing says that the plugin can search specialized sources.